# Sorting a handover list into a Claude Managed Agents setup

A developer receives five requirements for a localization agent. Each one maps to a piece of Claude Managed Agents, where an agent config defines the agent and a session is one run.

**"The strings live in our GitHub repository."** This becomes a `github_repository` resource. It takes the URL, with `mount_path` and `checkout` as options, and its token is supplied at session setup. The mount is filesystem-only, so opening a pull request would also require the GitHub MCP server.

**"Use this terminology file."** The file is uploaded through the Files API and attached in this shape:

```
{type: "file", file_id, mount_path}
```

A file seeded this way is read-only to the agent.

**"Return a Word document, written in our house style."** The prebuilt `docx` skill suits the document, just as `xlsx`, `pptx` and `pdf` suit their own formats. If the house style already exists as a custom skill, it is added by `skill_id`. Two skills sit far below the session limit of 500, a figure that covers prebuilt and custom skills together.

**"Character limits come from our app."** Here the developer's own application has to answer the call, which is the one situation that calls for a custom tool. The tool is declared with a name, a description and an input schema, and the developer writes the handler code.

**"Pick a sensible model."** `claude-opus-5-6` is the default choice for an agent. The alternative, `claude-fable-5-2` (Claude Fable 5.2), is chosen for the hardest long-horizon work, which nothing in this list describes.